Halfway through a form, the developer of an automaker's warranty-analysis tool pauses at the **AWS region** field. He is tempted to pick any value and fix it later, or to abandon the form and reuse one of the four workspaces that the company already has on Claude Platform on AWS.

Neither shortcut suits Enterprise Frontier Safeguards (EFS, in beta). EFS should get a new workspace even when others already exist. The region deserves a deliberate decision, because it can't be changed after the fact. Anthropic recommends `us-east-2` for the workspace's AWS region to avoid network transfer costs, though this is a recommendation and not a requirement. It is also a different setting from the region of the Amazon S3 bucket that EFS uses, where Anthropic's recommendation is `us-east-1`.